In a home-insurance quoting widget, the first step must always be a lookup of the address in a flood-zone table. On Claude Opus 4.7, the developer guaranteed this by configuring the request so the model had no option but to call that lookup.

Claude Opus 5.6 doesn't let a request force a tool call. Messages API code migrating from Claude Opus 5, Claude Opus 4.8, Claude Opus 4.7 or Claude Sonnet 5 has to account for the change. The `tool_choice` type must be `auto`, which is the default, or `none`, and another type can return a 400 error:

```json
{"tool_choice": {"type": "auto"}}
```

The replacement for forcing is to ask for the tool call in the prompt. The widget's prompt can say that every quote begins by calling the flood-zone lookup with the customer's address.